Skill files for a new version reach the Claude API as a multipart form upload. A call to `POST /v1/skills/{skill_id}/versions`, the beta Create Skill Version endpoint, carries the header `Content-Type: multipart/form-data`, and curl attaches a file with its `-F` option:

```bash
-F 'files[]=@/path/to/file'
```

The form field that carries the upload is named `files[]`, brackets included, and its type is an array of files.